**What the Unified Claude switch replaces (Enterprise Admin Console)**

The **Unified Claude** switch replaces the earlier **Chat** and **Advanced file analysis** switches and the switch that set `coworkTabEnabled`, which the Enterprise Admin Console no longer shows. If you haven't saved the new switch, your earlier settings decide what members get in current versions of Claude Desktop. Where Chat or tasks were on, members get Unified Claude (chats and longer tasks in one experience), with tasks, even if you turned off the switch that set `coworkTabEnabled`.